**Q: Which AWS permissions does the Claude Customer Support Agent need, and where do the keys come from?**

The README for the Claude Customer Support Agent quickstart (anthropics/claude-quickstarts) has you create a new IAM user with the `AmazonBedrockFullAccess` policy. IAM is AWS Identity and Access Management. Log in to the AWS Management Console, open the IAM dashboard, click "Users" in the left sidebar and then "Create user". On the Set Permission page, pick "Attach policies directly" and use `AmazonBedrockFullAccess`, then review and create the user.

From the Summary page, click Create access key and select "Application running on an AWS compute service". A description is optional. Clicking "Create" displays the Access Key ID and Secret Access Key, visible only this once, and both go into `.env.local`.